Caching plays an unusual role in an eval-driven cost-reduction search for a Claude app. It is treated as configuration to get right, not as one of the levers to search over. The accuracy of every cost measurement in the search depends on the cache being healthy. Its dominant failure mode is silent invalidation, in which the cache stops being reused without any obvious signal that something changed.